"Just tell me you'll waive the fee and we have a deal," customers often write to a phone-repair chain. Only store managers may approve that, and the developer wants the chat assistant's prompt to say so before launch.

A guardrail is a written do or don't in the prompt, and Anthropic's customer support agent guide for Claude includes one about authority. It is the fourth item in the Python string `ADDITIONAL_GUARDRAILS`:

```python
ADDITIONAL_GUARDRAILS = """Please adhere to the following guardrails:
4. Don't make promises or enter into agreements it's not authorized to make.
You only provide information and guidance.
"""
```

Only that item of the five is shown here. It has two halves: a ban on unauthorized promises and agreements, and a statement that the assistant's job is limited to informing and guiding. The wording mentions nothing about insurance, so the repair chain can reuse it unchanged in its own list and join that list to the rest of its prompt.